**I've got a Claude Code session going in my laptop's terminal and want to carry on with it from a different device. That's /teleport, right?**

That's the wrong direction. The command you want is `/remote-control`, which lets you continue the current local Claude Code session from another device. `/teleport` handles the opposite situation: it pulls a cloud session into the terminal where you run it. To choose between them, check where the session lives now. A session in the cloud that you want in this terminal calls for `/teleport`. A session running locally that you want to reach from elsewhere, as in your case, calls for `/remote-control`.